**`allowManagedHooksOnly` and force-enabled plugins in Claude Code**

`allowManagedHooksOnly` is a Claude Code setting whose interaction with plugin hooks was improved in version 2.1.101 (April 10, 2026). With the setting in place, hooks from plugins that managed settings had force-enabled were allowed to run. The improvement was specific to plugins force-enabled through managed settings.